Kenji, a freelance web developer, keeps Claude Code in a small pane at the bottom of his laptop screen and wants to browse add-ons without enlarging it.

The `/plugin` screens in Claude Code 2.1.326 were improved for this. The Discover and marketplace lists now fit short windows, keeping the cursor and key hints on screen, and they respond to Home, End, PgUp, PgDn, the mouse wheel and clicks. The Installed tab takes Home, End, PgUp, PgDn and clicks, and it counts the rows that are hidden, so Kenji can tell how much lies out of view. On the Errors and Stats tabs, long errors no longer fill the screen and long skill names no longer break the table. If he chooses to uninstall a plugin from an error, Claude Code asks first.